A community radio station's scheduling assistant has 150 rarely needed tools. Its developer wants to know where a tool ends up once Claude finds it halfway through a chat: at the very start of the prompt, or somewhere later.

The app runs `claude-sonnet-5-6` with the tool search tool on the Claude API, and the rare tools are marked `defer_loading: true`. Internally, the API leaves such deferred tools out of the system-prompt prefix. A discovered tool enters the conversation instead. When Claude's search finds, say, a tool for swapping show slots, the API appends a `tool_reference` block inline in the conversation. It then expands that block into the full tool definition before passing it to Claude.

The developer inserts nothing by hand. He sends all definitions in `tools` on each request, deferred ones included, because the API needs them for the search and the expansion.